The smallest working layout for calling the Claude API from C# has two parts in a fixed order. Namespace imports such as `using Anthropic;` open the file, and the code that creates the client and sends the request sits directly beneath them as top-level statements, with no enclosing class. With the Anthropic C# SDK, this layout goes in a plain `Program.cs`:

```csharp
using System;
using Anthropic;
using Anthropic.Models.Messages;

AnthropicClient client = new();

var reply = await client.Messages.Create(new MessageCreateParams
{
    Model = "claude-opus-5-6",
    MaxTokens = 1024,
    Messages = [ new UserMessageParam { Content = "What is the capital of France?" } ],
});

Console.WriteLine(reply);
```